**So the Behavior Contract in the brief is basically what turns into our regression suite?**

Yes. The code-modernization plugin's modernize-brief command fills the Behavior Contract with the P0 rules from `BUSINESS_RULES.md`, meaning the rules the system's core purpose depends on or that are costly if wrong. They must be proven equivalent before any phase ships, and they become the regression suite. Any P0 rule below High confidence is flagged as a blocker that needs confirmation from an SME (subject-matter expert) before its phase starts.

One case differs. For an uplift, a same-stack version bump, that has no rules file, the contract is the baseline: `analysis/$system/BASELINE.md` and the result files it points to, which the new version must reproduce.